**How the playbook covers the whole lifecycle**

Covering the software development lifecycle (SDLC) from end to end takes six groupings in Claude Academy's AI-native SDLC playbook, named Plan, Design, Build, Test, Deploy and Maintain. These stages are non-linear. The units sorted into them, such as "Give Claude a feedback loop" under Test, form the heart of the playbook and are called plays.